**Q: We resell API access to a customer and I'm onboarding them to EFS. I can't find the access type setting when adding a user profile in the Console. Where is it?**

The Claude Console has no way to set it. The field is `access_type`, and because the Console can't set it, the user profile for a customer who buys API access from you must be created with the API when you onboard them to Enterprise Frontier Safeguards (EFS).

The field's name varies by SDK language. Java and PHP call it `accessType`, while C# and Go call it `AccessType`. After the profile is created and marked as eligible, store its ID with your customer record.